**What stays the same across platforms when retrieving a Claude API environment**

The host and the authentication change depending on where an environment is retrieved: an API key as bearer token on the direct Anthropic API, SigV4 signing on Claude Platform on AWS, and a gcloud access token on Google Cloud (Anthropic managed). Two header lines do not change across those three example calls to the beta Get Environment endpoint. They are the beta header `anthropic-beta: managed-agents-2026-04-01` and the version header `anthropic-version: 2026-10-21`.